**`anthropic:unknown` values and cost with no value**

`anthropic:unknown` is a prefix that can appear on values in Usage and Cost Analytics API reports with chat and session tags. A value that starts with it isn't one of the tag's values. Separately, some cost has no tag value at all, even for a member who tags all their work. These reports count tagged chats and sessions along with claude.ai projects and are in beta for eligible Claude Enterprise organizations.